**Fiscal.ai connector for Claude**

Fiscal.ai is a connector listed on the Claude marketplace, where it appears under the tagline "Clean Public Equity Fundamental Data". A connector of this kind is added to Claude so that its data can be reached from within Claude. The Fiscal.ai listing describes the product as a way to access institutional-grade financial data directly within Claude, and the tagline places its focus on the fundamentals of publicly traded companies.